**Q: How does the Cookbook's retrieval evaluation decide that a result is a hit? Fuzzy match?**

It uses exact string equality. In the Claude Cookbook contextual retrieval guide (September 13, 2024), the Python evaluation code strips leading and trailing whitespace from both the golden chunk (the known correct answer) and each retrieved chunk, and counts a hit only when the two are identical:

```python
retrieved_content = (
    doc["metadata"]
    .get("original_content", doc["metadata"].get("content", ""))
    .strip()
)
if retrieved_content == golden_content:
    chunks_found += 1
    break
```

The lookup order matters. The metadata field `original_content` is compared when it exists, `content` is the fallback, and an empty string is used when neither is present. A chunk that is similar to the golden text but differs from it in wording does not count.